After a reorganization at her logistics company, Amara is asked to move a document from the old team's memory store to the new team's. She plans to edit one line in Terraform and expects the document to slide across unchanged.

That is not how the Anthropic Terraform provider handles it. On the `anthropic_beta_bedrock_memory` resource, which represents a text document at a path inside a memory store, the required `memory_store_id` argument is the ID of the store to create the memory in, in the form `memstore_...`. This argument cannot be updated in place. Changing it replaces the resource: Terraform destroys the existing memory and creates it again in the store that the new ID names. Amara should treat the edit as a destroy and re-create, and tell her colleagues so before she applies it.